# Exercise: find four faults in a translation-checking workflow

In Claude Managed Agents (beta), an agent with dynamic workflows writes a workflow of phases, along with prompts for the agents that work in each run's threads. Read this summary of one and name its weaknesses.

1. Phase A lists strings changed since the last release and returns `changed` and `skipped`.
2. Phase B starts one translator for each item in `changed`.
3. Phase C starts three raters, told to "mark each string confirmed" and save notes in one folder.
4. Phase D reports the strings that all three raters confirmed.

The team also requires that brand names are never translated.

## Solution

**A list that can be empty.** Phase B depends on `changed`. With no items, there is nothing to translate or rate.

**A loaded word.** Check how the rater prompt defines "confirmed". Here it gives no definition. Words such as "passed" deserve the same check.

**An ignored value.** No later phase uses or checks `skipped`.

**Raters who can see each other's notes.** Separate threads have separate conversation histories, but all of a run's threads share the session's container and files. The raters are independent only if their prompts keep them out of one another's files, and these prompts do not.

## The brand-name rule

A rule that must reach every agent needs explicit wording in the system prompt:

```text
Never translate brand names. State this to every agent word for word.
```

Afterward, search the workflow for the rule's words. The API does not return the workflow, so the agent has to print it. That is a paid turn, and the printout is the agent's copy, not a record.